**Q: Saw something called "Fibery" in the Claude marketplace. What does it do?**

A: Fibery is a plugin listed in the Claude marketplace on claude.com, and its listing gives it two jobs. The first is setup: you describe how your company, team, shop or club works, and the plugin gets that running in Fibery. The second is review, because it also audits your Fibery workspace. In the listing's own words: "Describe how your company, team, shop or club works and get it running in Fibery, from sales and OKRs to repair orders, production queues and volunteer programs. Also audits your workspace." The listing page has an "Add to Claude" link for the plugin.